A Compliance Access Key (`sk-ant-api01-...`) for the Claude Compliance API has immutable scopes: the set chosen at creation cannot change afterward. If a request fails with a 403 `permission_error` because a scope such as `read:compliance_org_data` is missing, the existing key cannot be edited to include it. Adding the scope means creating a new key with that scope selected and resending the request with it.